# Worked example: reading Compliance Settings on Claude Platform on AWS

An administrator whose organization belongs to a parent organization wants to see whether the Compliance API is enabled. She uses Claude Platform on AWS, so she calls the beta organization endpoint Get Compliance Settings with a SigV4-signed curl command:

```bash
curl https://aws-external-anthropic.$AWS_REGION.api.aws/v1/organizations/compliance_settings \
    -H 'anthropic-version: 2026-10-21' \
    --aws-sigv4 "aws:amz:$AWS_REGION:aws-external-anthropic" \
    --user "$AWS_ACCESS_KEY_ID:$AWS_SECRET_ACCESS_KEY" \
    -H "x-amz-security-token: $AWS_SESSION_TOKEN" \
    -H "anthropic-workspace-id: $ANTHROPIC_AWS_WORKSPACE_ID"
```

Her region appears twice, once in the host name and once in the `--aws-sigv4` string. The access key ID and secret access key go in `--user`, the session token in `x-amz-security-token`, and the workspace ID in `anthropic-workspace-id`.

Suppose the `state` object in the response has `type` set to `"enabled"`. The Compliance API is then on for her organization. Since a parent organization exists, two explanations fit: the state was inherited from the parent's configuration, or the Compliance API is on for her organization by itself.

Her response contains no `access_transparency` field, the read-only indicator of whether Access Transparency is on. That is expected, because the field requires the `anthropic-beta: efs-2026-10-01` header, which this command omits, and also requires Access Transparency to be available to the organization.

One caution applies when that field is returned by an update to Compliance Settings. If the Access Transparency status can't be read, the update is saved anyway and shows `disabled` whatever the true status is, whereas a GET returns an error. The way to confirm the real status afterward is to get the settings again with the beta header.